**Q: I count six callbacks to implement for the authentication listener in Zoom's Windows Meeting SDK. Does that match?**

It matches the list in the Virtual Method Implementation Guide from the partner-built Zoom plugin in Anthropic's `knowledge-work-plugins` repository. According to that guide, the interface `IAuthServiceEvent`, declared in `SDK/x64/h/auth_service_interface.h`, requires 6 methods: `onAuthenticationReturn`, `onLoginReturnWithReason`, `onLogout`, `onZoomIdentityExpired`, `onZoomAuthIdentityExpired` and `onNotificationServiceStatus`. The first five are cross-platform. The sixth, `onNotificationServiceStatus`, is Windows-only, but it must be implemented on Windows. The guide also cautions that different SDK versions have different required methods.